**My Managed Agents stream delivers whole messages fine, but I never see `event_start` or `event_delta`. I already enabled previews for this session on an earlier connection, so what's wrong?**

Check two causes. The first matches your description: `event_deltas[]` is set per connection, not per session. Every stream you open in Claude Managed Agents has to opt in to live previews (incremental assistant text) itself, as in this Python SDK call:

```python
stream = client.beta.sessions.events.stream(
    session_id=session.id,
    event_deltas=["agent.message"],
)
```

The second possibility is that the turn ran on a different thread from the one you are reading, since a connection previews only its own thread. List `GET /v1/sessions/{sid}/threads` to find which thread ran, and open that thread's stream with the opt-in parameter.